Scheduled deployments, which run agents at set times, outlast their creator's access on a self-hosted Claude Managed Agents server: after the person leaves or loses their role, sessions keep starting in their name. An administrator ends the runs permanently in four steps:

1. Find the person's subject in the identity provider. This is the `sub` claim unless `subject_claim` is set to another claim.
2. List the person's scheduled deployments using that subject.
3. Confirm that every result names the person as creator.
4. Archive each one.